**Plans affected by the OneLogin SSO/SCIM email mismatch**

The OneLogin SSO/SCIM email mismatch is an access problem in which the email sent at single sign-on (SSO) differs from the email that SCIM provisioning sent when it set up a Claude seat. It applies to two kinds of customers: Claude Enterprise plans and Console organizations, in both cases when they use SCIM provisioning. Claude Team plans are outside its scope, since SCIM provisioning isn't available on Team plans.